**To be safe, I'm saving each generated SVG three ways in my Claude eval: as an attachment, as a screenshot file, and as a code block in the response. Overkill?**

Yes. The claude-api skill's eval reports use one slot per artifact. Put the output once in `Turn.attachments`, the attachments list on the trace turn that produced it, and let the full viewer render it. Skip the separate screenshot file, and don't depend on a fenced block in the response text. The full viewer suppresses its inline-render toggle on any turn that already has attachments, so the structured slot is the single source for that artifact.

```json
{"role":"assistant","content":"...","attachments":[{"kind":"svg","ref":"baseline/out/case_5.svg"}]}
```